**Q: My understanding is that Anthropic's pitch-deck skill wants the header row in the template's brand color and the total row visibly set apart. True?**

True on both counts. The table guidelines in the pitch-deck skill of Anthropic's financial-services repository, which Claude uses to populate investment banking templates, describe two special rows. The header row has bold text, in white or another contrasting color, on a background shaded in the template's brand color. A consensus or total row is also bold, and it is set off from the rest by a separator line above it and by distinct background shading.